A Windows endpoint administrator pushes new Claude Desktop policy values to the registry across her fleet. Staff leave the app open for days, so she has been emailing everyone a request to quit and reopen it. The company uses a third-party (3P) deployment.

The app can do the asking. For 3P deployments, Claude Desktop v1.46388.1, released 2026-09-04, added the restart prompt for cases where device-managed configuration changes while the app is running. That covers the managed plist, the Windows policy registry, and the Linux managed-settings file. The prompt escalates to a required restart after `relaunchEnforcementHours`, a window whose default became 24 hours in that release.

Previously, only configuration changes served from a customer bootstrap endpoint prompted a restart, which is why her registry changes produced no prompt on earlier versions.